**Checking both the path and the content of a file write**

Catching secrets inside a file, not only a suspicious path, requires the check to see the content. One Claude Code plugin example passes an LLM `$TOOL_INPUT.file_path` and the first 200 chars of `$TOOL_INPUT.content`, then asks for 'approve' or 'deny' on four criteria:

```
Verify: 1) Not system directories (/etc, /sys, /usr) 2) Not credentials (.env, tokens, secrets) 3) No path traversal 4) Content doesn't expose secrets.
```

Anthropic's plugin-dev hook migration guide presents this as its prompt hook for file write validation, with the matcher `"Write|Edit"`, and says it also copes with symlinks and edge cases.